When a Claude Team plan organization is charged only the gap between two seat prices, and only for what remains of the billing cycle, the cause is a seat upgrade. An owner moved a seat from Standard to Premium partway through the cycle, and Anthropic invoiced the prorated price difference immediately. For Team plans bought directly on the web, the document carrying this Standard-to-Premium upgrade charge is a seat change invoice.